**Enterprise managed policy settings in Claude Code**

Enterprise managed policy settings let Claude Code admins push out configurations and permitted MCP (Model Context Protocol) tools to all users. These settings take precedence over both user settings and project settings. Anthropic's guide "Scaling agentic coding across your organization" says that this centralized approach transforms Claude Code "from a powerful but potentially inconsistent individual tool into a governed, enterprise-ready development platform."